Claude Managed Agents has beta status, and its beta header is `managed-agents-2026-04-01`. Async tools, which let a client message an agent while a slow custom tool runs, belong to Managed Agents and share that status. In the Python SDK, the calls sit under `client.beta`: agents are handled through `client.beta.agents` and sessions through `client.beta.sessions`.

```python
from anthropic import Anthropic

client = Anthropic()
# client.beta.agents.create(...)
# client.beta.sessions.events.send(...)
# client.beta.sessions.events.stream(...)
```